Snowflake, BigQuery and PostgreSQL are the three warehouse backends named in the listing of a Claude plugin for Apache Airflow and Astronomer. They are given as examples from a larger set, which the listing puts at 25+ supported backends. The plugin making this claim of warehouse support is Astronomer Data Agents, found in the Claude plugin marketplace.